AI Producer by OpusClip is a connector listed in the Claude marketplace on claude.com under the tagline "Edit videos with AI". Its listing says that it lets users create an editable talking-head video in chat. The listing offers an "Add to Claude" link for adding the connector.